**Our deploy script serializes unset config fields as `null`. We have workflows disabled on a `multiagent_20261001` agent in Claude Managed Agents (beta), and I've always treated null and missing as equivalent. Safe?**

Not for `workflows`. On an update to an agent whose dynamic workflows are disabled, the two cases go opposite ways:

- Leaving `workflows` out of the update keeps workflows off.
- Sending `workflows: null` enables them.

A script that emits `null` for unset fields would therefore switch workflows back on with its next update, and the agent could start workflow runs again, with every agent in a run using tokens. Either drop the key from the update entirely, or have the script send `workflows: {"type": "disabled"}` explicitly.